**A project is missing after importing into Claude Desktop on 3P**

Two causes can keep one type of claude.ai project from showing up in Claude Desktop in third-party (3P) mode. The app may be older than 20.24353.0, or the export may have omitted the project, which can happen when it is shared with others. Users should therefore confirm every arrival and save anything they need directly from claude.ai. The type in question is a project with a main chat and threads; when it does come through, it is a regular project holding one chat for the main chat and one per thread.